One installation setting can cover every Plugin in a marketplace that lacks a setting of its own, including Plugins that join the marketplace afterwards. Each such Plugin receives the marketplace's default as its organization-wide setting. In the Claude API, an organization sets that default on a plugin marketplace it owns with this request:

```
POST /v1/organizations/plugin_marketplaces/{marketplace_id}
```

The beta organization endpoint that handles the request is named Update Plugin Marketplace.